The operations lead at a game studio wanted quick back-and-forth conversations cleared from developers' machines after 30 days of sitting untouched, while coding work stayed put indefinitely. He assumed a single switch would wipe everything at once.

In Claude Desktop on third-party (3P), session retention works per kind of session instead. There are three settings, each taking a number of days: chatSessionRetentionDays for chat sessions, coworkSessionRetentionDays for Cowork sessions and codeSessionRetentionDays for Code sessions. Sessions are kept for any kind whose setting is left unset. For his plan, he sets chatSessionRetentionDays to 30 and leaves the other two alone, so idle chat sessions and the files the app stored for them are permanently deleted after 30 days, while Cowork and Code sessions remain. Anthropic described this in its Sep 10, 2026 changelog entry.